**Inspecting devices and participants in a Zoom Video SDK web app**

Which camera and microphone are active, whether video is being captured, whether audio is muted, whether HD is supported and what the maximum quality is can all be read from the media stream, as the Zoom plugin's debugging tips show.

```javascript
console.log('Active camera:', stream.getActiveCamera());
console.log('Active mic:', stream.getActiveMicrophone());
console.log('Capturing video:', stream.isCapturingVideo());
console.log('Audio muted:', stream.isAudioMuted());
console.log('HD supported:', stream.isSupportHDVideo());
console.log('Max quality:', stream.getVideoMaxQuality());
```

Per-participant details, namely `userId`, `displayName`, `bVideoOn`, `muted` and `audio`, come from the client through `client.getAllUser()`.